**From a `memstore_...` ID to a session that uses it (Python)**

Creating a memory store in Claude Managed Agents returns an ID beginning with `memstore_`, and that ID is what connects the store to a session. Put it in `memory_store_id`, set `type` to `memory_store`, and place the dictionary in the `resources` list of `client.beta.sessions.create`. Add `access` or `instructions` only when needed. Memory stores are in beta.

```python
store = client.beta.memory_stores.create(
    name="Style Guide",
    description="House writing rules.",
)
session = client.beta.sessions.create(
    agent=agent.id,
    environment_id=environment.id,
    resources=[
        {
            "type": "memory_store",
            "memory_store_id": store.id,
            "access": "read_only",
            "instructions": "Consult before drafting.",
        }
    ],
)
```